A closing checklist has to start somewhere, and for an M&A deal the starting point is the signed or near-final purchase agreement. Conditions precedent, closing deliverables and covenants carrying a pre-closing deadline are all pulled out, and every resulting item cites its agreement section, for example "Purchase Agreement §7.1(a)". Where the conditions precedent sit varies from one agreement to another, which is why Claude is instructed to go by the real headings. Anthropic's claude-for-legal repository calls this initialization step Mode 1 of the corporate-legal plugin's closing-checklist skill.